`GET /v1/organizations/analytics/user_cost_report` is marked legacy. It belongs to the older set of Claude Enterprise usage and cost reports and returns per-user cost in USD for organizations on a Claude Enterprise plan. Anthropic recommends that new integrations call `GET /v1/organizations/analytics/cost` in the Usage and Cost Analytics API instead. For integrations that already depend on the legacy endpoint, Anthropic provides a guide titled "Migrate from the Claude Enterprise usage and cost reports."